**Why security operations must speed up: the argument in Anthropic's Zero Trust for AI agents guide**

Anthropic's Zero Trust for AI agents guide treats the protection of deployed agents as half of the security job. The remaining half is operating a defense quick enough to contend with attackers who are themselves accelerated by AI. Two observations support the claim. When exploits appear within hours of a patch, a response process measured in days is too slow. And agentic adversaries might attack hundreds or thousands of systems while a person reviews a single alert.

Traditional security operations assume that humans analyze alerts and choose responses. The guide says this method struggles when attackers can probe defenses, adapt their techniques and exfiltrate data faster than analysts can react. Its remedy keeps people in the loop and changes their work: it aims "to move humans off the bookkeeping and onto the decisions." Evidence collection, enrichment, correlation and documentation are automated. Calls on containment, disclosure and customer communications stay with people, whose decision speed during an incident should never be rate-limited by gathering evidence or producing write-ups.

This division shows up at both ends of an incident. At intake, the guide wants each inbound alert investigated automatically before a human sees it. A triage agent holding read-only access to the SIEM (security information and event management system) and a well-scoped set of query tools can point analysts toward the alerts most in need of human judgement. At the response end, automated responses should raise alerts for human review, and a high-impact response should wait for human approval even when an automated system recommends it.